Two kinds of wrong answer lead to two kinds of next step. When prior-grade content is not yet secure, the response is a prerequisite gap, and the teacher is pointed to a specific prior standard code and the sub-skill to revisit. When one part of the current demand is the trouble, it is an on-grade confusion:

```html
<td>[What the student did, observably] — on-grade confusion: [which part of this demand]</td>
<td>[Sub-skill or representation — distinct from every other row]</td>
```

Either label follows an observable description of what the student did. Anthropic's `k12-check-for-understanding` skill, in `anthropics/k12-teacher-skills`, shapes its teacher guide's distractor (wrong-choice) rows this way.